`role` is a field in a Zoom Meeting SDK signature that has to match the action being performed. The Meeting SDK Signature Playbook, in the partner-built Zoom plugin for Claude, gives two values:

- `0` = join as attendee
- `1` = start as host

A signature for someone joining as an attendee carries `0`, while one for starting the meeting as host carries `1`.